# Worked Example: A Checklist for a Release with a Migration and Feature Flags

Suppose an engineer is about to ship a release of a billing service. The release includes a database migration, and the team uses feature flags. The deploy-checklist skill, part of the Engineering plugin in Anthropic's knowledge-work-plugins repository, lists deploying a change with database migrations or feature flags among its intended uses, alongside shipping a release, verifying CI status and approvals before production, and documenting rollback triggers in advance.

The engineer types `/deploy-checklist` followed by the service name, and the skill generates a checklist for verifying readiness before shipping. Its Pre-Deploy portion reads:

```markdown
### Pre-Deploy
- [ ] All tests passing in CI
- [ ] Code reviewed and approved
- [ ] No known critical bugs in release
- [ ] Database migrations tested (if applicable)
- [ ] Feature flags configured (if applicable)
- [ ] Rollback plan documented
- [ ] On-call team notified
```

Both items marked "if applicable" apply to this release, so the engineer needs the migration tested and the flags configured.

The skill also tailors the checklist to what the user says about the deploy. Saying "This includes a database migration" adds migration-specific checks. Saying "We use feature flags" adds flag verification steps. The engineer says both. A third trigger, "This is a breaking API change", would add steps for notifying the API's consumers, but the billing release changes no API contract, so the engineer leaves that statement out.